The `usage` field on a Claude Managed Agents dream resource reports the exact token totals that the dream is billed for. The C# and Go SDKs spell it `Usage`. A dream is a research preview asynchronous job that builds a reorganized memory store from an existing store and past sessions. With the Python SDK, retrieve the dream and read the field:

```python
dream = client.beta.dreams.retrieve(dream.id)
print(f"status={dream.status} input_tokens={dream.usage.input_tokens}")
```